While a secondhand bookshop's sourcing agent checks dealer catalogs, the owner types "hardcovers only." The app forwards this as a system message right after the catalog result, and the agent keeps proposing paperbacks.

Claude Sonnet 5.5 and Claude Haiku 5.5 are trained to resist prompt injection through tool results, so they can treat a system message placed right after a tool result as untrusted text and ignore it. The owner's words belong in a `text` block after the last `tool_result`, inside the same `user` message. A notice from the harness (the app's own code), such as a reminder, goes in a separate mid-conversation system message after that `user` message:

```
user:
  tool_result   catalog A
  tool_result   catalog B
  text          "hardcovers only"
system:
  harness reminder
```

A notice and the user's words never share a block. On Claude Sonnet 5.5, reminders should also not follow every tool result.